Deep is the most thorough of the three review levels in Claude's Code Review. Review levels let Owners choose how thorough Code Review is, and the other two are Quick and Standard. Anthropic's changelog states the trade-off for Deep directly: it takes the longest and costs the most. Deep is not the default, since that role belongs to Standard.